An IT administrator at a logistics firm is configuring a Zoom automation that a colleague built with Rivet on a Server-to-Server OAuth app. He has entered the client ID and client secret, but a line for the account is still blank, and he wonders whether he can skip it.

He needs to fill it in. According to the Rivet SDK reference in the partner-built Zoom plugin for Claude, `RIVET_ACCOUNT_ID` is the account ID for Server-to-Server (S2S) OAuth module clients. The reference marks it "S2S only", so it applies to his app and is unnecessary for modules that do not use Server-to-Server OAuth.

The value is in the Zoom App Marketplace: he opens the Server-to-Server OAuth app and looks under App Credentials. His `.env` then carries it next to the two always-required keys:

```env
RIVET_CLIENT_ID="..."
RIVET_CLIENT_SECRET="..."
RIVET_ACCOUNT_ID="..."
```